Priya wrote a small add-on for Claude Code that was supposed to add a custom command. She starts a session, everything runs smoothly, no crash appears, and her command is simply missing. She assumes Claude Code never noticed her work.

A quiet session doesn't prove that. Her add-on is a Claude Code mod, and when a mod's module or one of its hooks fails, Claude Code skips the failing part and lets the session continue. A broken mod can therefore look exactly like a mod that does nothing.

Priya should start with two checks: what Claude Code read from her mod's files, which `claude plugin validate` reports when given the mod's directory, and where Claude Code reports a problem, which is the transcript, the debug log or stderr depending on the session type. Then she matches the symptom or message to its cause.